**I scrubbed a leaked API key out of an old turn. Is `drop_block` enough to carry on with the Claude conversation?**

No, because `"drop_block"` leaves that thinking in your stored history. After removing a secret, personal data or injected text, remove the invalid thinking by hand. The same applies when the beta setting `prefix_mismatch_behavior` cannot be sent or when thinking is off. Your edit fails the Claude API's prefix check, which requires the conversation before a replayed thinking block to be unchanged. Strip the block that the 400 error names, plus every later `thinking` and `redacted_thinking` block, and keep them out. If the history holds `role: "system"` messages or two same-role messages in a row, strip every such block instead.